Context editing on Claude Platform is eligible for zero data retention (ZDR), with restrictions that apply to Covered Models. The feature, in beta and used at `/v1/messages` with `context_management`, selectively clears content from conversation history. Its context edits, namely tool use clearing and thinking clearing, are applied in real time.